Running a first test of a food-truck menu generator, a developer sees the script finish in silence and cannot tell what came back. Dumping the entire response object seems excessive before any parsing code exists.

The script called the Claude Messages API with the `pdf` Agent Skill in `container.skills`, the code execution tool in `tools` and `model="claude-opus-5-6"`. One line after `client.messages.create` in the Python SDK gives a quick look at the result:

```python
print(f"stop_reason={response.stop_reason}, blocks={len(response.content)}")
```

It prints the response's `stop_reason` value and the number of content blocks in `response.content`. The line does not retrieve the menu. That file was saved in the code execution container, so the developer still has to extract its file ID from the response and download it with the Files API.